A podcast network's sync job saves Claude's Slack add-on list at 8 a.m., waits for a producer's approval, and writes an edited copy back after lunch. Twice now, a transcript tool that an editor added mid-morning has vanished.

The delay is the cause. In the Claude Tag API, a beta for Claude Enterprise organizations, a Bundle is the object that loads plugins into Claude's Slack sessions, and an update drops every plugin absent from the request. That includes one added in claude.ai after the job took its copy. The job should read the Bundle's plugins again once approval arrives, apply the approved addition or removal to that fresh list, and send the result.

One more input deserves a check before sending: an empty list takes all plugins off the Bundle, so a bug that leaves the list blank would strip it bare.